# Decision guide: moving from Claude Opus 5.6 to Claude Fable 5.2

**Which migration path applies?** Follow the steps for Claude Opus 5.5, treating `claude-opus-5-6` as the ID you replace with `claude-fable-5-2`. Most of those steps transfer because Claude Opus 5.6 matches Claude Opus 5.5 in prices, rate limits and default effort. Four questions cover where the paths diverge.

**Do conversations in progress rely on earlier reasoning?**
- If yes, let them finish on Claude Opus 5.6. Claude Fable 5.2 can't read thinking blocks (the returned reasoning) written by Claude Opus 5.6, and the API removes them without raising an error.
- If no, they can switch, and they continue without those blocks.
- For traffic going the other way, from Claude Fable 5.2 to Claude Opus 5.6, the reasoning is preserved.

**Does your configuration name `claude-opus-5-5` as a fallback model?** A fallback model re-runs requests that the first model declined. Substitute one of the fallback targets permitted for Claude Fable 5.2.

**Do you use structured outputs?** Compare your requests with the schema complexity limits of Claude Fable 5.2, which are lower. Strict tools are one example: the ceiling is 20 rather than 256. A request with 40 strict tools fits the Claude Opus 5.6 limit and gets a 400 error on Claude Fable 5.2.

**Does your code already pass the prefix check on Claude Opus 5.6?** That check looks for mid-conversation changes to `system`, `tools` or earlier messages when thinking blocks are sent back. If your code passes, skip the retest, since Claude Fable 5.2 looks for the same edits to earlier turns.